**Trimming a pasted block of proxy settings**

Every service at a podcast hosting company gets the same three pasted variables: `HTTP_PROXY`, `HTTPS_PROXY` and `NO_PROXY`. A developer is about to paste them into the new MCP tunnel for Claude Enterprise, which must reach Anthropic through the company's HTTP forward proxy.

Only one of the three belongs there. The tunnel stack's setup component and tunnel client both take the forward proxy's address from `HTTPS_PROXY`. Despite the variable's name, the address starts with `http://`:

```yaml
HTTPS_PROXY: http://proxy.example.corp:3128
```

She removes `HTTP_PROXY`, which shouldn't be set. She also drops `NO_PROXY`, along with the list of internal MCP server names that she had drafted for it. That variable isn't needed, because only connections to Anthropic use the forward proxy. The line above is the Docker Compose form; on Helm, the same name and value go into `extraEnv` entries in `values.yaml`.